**Is Claude still working on my pull request?**

After you run `/ship` or `/steward` in Claude Code, Claude keeps handling failing checks, conflicts and comments from your session, which is called a watch. To confirm in a terminal that it is still active, wait until the review has finished and Claude is idle, then look for a scheduled task whose name begins with `/steward --tend`. The command that lists that task is `/tasks`. A watch that is over is marked differently, by a line starting with `Stopped watching`.